**Can Claude Code just refuse unlisted hosts for sandboxed commands, with no approval prompt?**

Set `sandbox.network.strictAllowlist` to `true` in user settings, managed settings, or `--settings`:

```json
{
  "sandbox": {
    "network": {
      "strictAllowlist": true
    }
  }
}
```

Claude Code then denies sandboxed commands access to hosts outside the allowlist instead of prompting for approval. In-process tools such as `WebFetch` are an exception and keep following their own permission rules.

The key is a Boolean that defaults to `false`. At that value, your permission mode determines whether Claude Code allows an unlisted host, asks you about it, or refuses it, unless a setting such as `allowManagedDomainsOnly` refuses the host first.